**How has Epic actually used Claude projects with customer-facing teams? I'm after a real example.**

Seth Hain, SVP of R&D at Epic (the healthcare technology company behind MyChart), gave one at Anthropic's event "The Briefing: Enterprise Agents," in conversation with Jonathan Dahlberg, head of Anthropic's applied AI team. He described an Epic team that works with customers on operationalizing access to care, which he explained as making sure patients get scheduled with the right specialist right out of the gate. That team built a shared Claude project and used it to have conversations about what was happening across each of its customers. Hain offered it as an illustration of how AI work at Epic had changed.